**Carrying user preferences from one interaction to the next**

Some agents talk to the same people repeatedly and should retain what each person prefers. With Claude Managed Agents, the way to have an agent learn those preferences and keep them over multiple interactions is to give it a Memory store. For a worked example, see the April 2026 Claude Cookbook recipe "Build agents that remember your users".